Two analysts at a software company keep arguing over how to calculate their numbers, and their manager wants one shared list of formulas, along with some idea of what counts as normal.

The `performance-report` skill in Anthropic's marketing plugin (knowledge-work-plugins repository) carries a reference titled "Metric Definitions and Benchmarks". It has six tables: email marketing, social media, paid advertising (search and social), SEO/organic search, content marketing, and overall marketing/pipeline. Every metric in them has a definition and a column headed "What It Tells You", so the analysts can agree on both the calculation and its meaning.

The manager should know one limit. Only the email table has a benchmark range column, with entries such as 15-30% for open rate. The other five tables define and interpret their metrics without giving typical ranges.